A team that works on Amazon Bedrock, Google Cloud, Microsoft Foundry, or the Claude API can run Anthropic's working reference for commerce agents on that platform. Those four are where the commerce agents blueprint runs, as announced on Sep 2, 2026. The blueprint is a starting point for building, with Claude, an agent that acts for the store (a merchant agent) and an agent that acts for the customer (a shopping agent).